**The same redirect URI list at three points in an app's life**

A redirect URI is the address that the browser returns to after someone signs in. For a Sign in with Claude OAuth app (a beta feature, managed in the Claude Console), how much domain proof that list requires depends on when you touch it. Proving a domain means showing control of it, which the Console can ask you to do with a DNS TXT record.

*At publication.* One domain needs proof: the app's own. It is read from the homepage by taking the hostname and removing a leading `www.`, which turns `https://www.example.com` into `example.com`. The redirect URIs are free to sit somewhere else. A callback hosted by an authentication vendor, on a domain you never proved, doesn't block publishing.

*After the app is live.* That freedom ends for additions. A new URI that isn't local has to be on a proven domain, and the homepage has to be on one too. Two kinds of edit stay unrestricted: adding a URI on `localhost`, `127.0.0.1`, or `[::1]`, and removing or reordering entries. Neither needs proof, and neither starts a review.

*While a review is running.* The homepage becomes a precondition for every redirect URI edit, including the local additions, removals and reorderings that otherwise need nothing. Each newly added URI that isn't local must also be on a proven domain. Entries that were already registered are left alone, so the vendor callback from the first stage still needs no proof.

One practical step follows from this order: register every redirect URI that you need before publishing, especially any on a domain that you can't prove.